**Q: I'm new to monitoring and keep seeing names like Loki and Tempo next to Grafana. What are all these, and who makes them?**

They are parts of the observability stack from Grafana Labs, a company that has worked on how organizations visualize and understand their data since 2014. Each tool covers one kind of job. Grafana handles visualization, Mimir handles metrics, Loki handles logs, Tempo handles traces, and Pyroscope handles continuous profiling. Anthropic's case study on Grafana Labs lists these five when describing the company, which uses Claude to power its Grafana Assistant.